100 tabs and 200 state changes are the most that one tab report can hold in the Claude API's browser use tool. Its strings are bounded too: 4,096 characters is the ceiling for a tab's `title`, its `url`, and its `tab_id`, and the `tab_id` cannot be an empty string. Newlines, other control characters, and the Unicode line and paragraph separators are forbidden in all three values. The API enforces these rules on the `browser_state` content block, which your application returns in tool results to describe its open tabs.